Oskar, a QA engineer, finished a test cycle and archived his Claude Code sessions on the machine he last created from Claude Desktop. The machine is due for deletion, yet Desktop still holds it as the SSH connection behind his team's **Dev box**.

This is how `sshHostCommands` entries behave. Such an entry runs a team's tool to create a remote machine, and Desktop keeps the newest machine that the entry created as that entry's SSH connection. To stop using it, Oskar has two options. He can create another machine, or he can remove the `sshHostCommands` entry. If an administrator deployed the entry, he asks that administrator to remove it.

A replacement machine keeps running until someone deletes it with the tool. After either option, Oskar deletes any remaining connection to the old machine, then quits and reopens Desktop to close the connection.